# Thinking on Claude Fable 5.2, explained for Claude Opus 5 developers

Adaptive thinking means that the model determines when and how much to reason before it answers, while the effort parameter controls how deeply. On Claude Fable 5.2 it is always on. Claude Opus 5 lets a Messages API request turn thinking off with `thinking: {type: "disabled"}`, provided effort is `high` or lower. Claude Fable 5.2 answers that setting with a 400 error whatever the effort level, so the field has to be removed, and a lower effort level becomes the way to limit token spend.

Two habits from thinking-disabled code need attention. First, `max_tokens` is a single allowance for thinking and response text together, so a value sized for the answer alone should be revisited. Second, `thinking` blocks arrive ahead of the text, so `content[0].text` is no longer a safe way to find the answer. Pick blocks by their `type`.

Thinking blocks also carry the narration between tool calls. Claude Opus 5 returns such text in `text` blocks. Claude Fable 5.2 returns it in progress-update `thinking` blocks, with no more than one before each tool call. An interface that shows narration sets `thinking.display` to `"updates"` (in beta) to get the updates as text with reasoning hidden, or to `"summarized"` to get both, and then renders the non-empty `thinking` blocks that sit between `tool_use` blocks.

Reasoning travels between the two models in one direction only. Claude Fable 5.2 reads blocks from Claude Opus 5, so a conversation that moves from `claude-opus-5` to `claude-fable-5-2` keeps its earlier reasoning. Claude Opus 5 can't read blocks from Claude Fable 5.2. The API removes them before the model receives them, the request succeeds, and the removed blocks aren't billed.